Fatima wanted a solid red placeholder for failed video in her WPF telescope-club app. She wrote 255 into the first byte of each pixel and got blue.

The byte order explains it. The Zoom plugin's UI Integration Guide for Zoom Video SDK Windows includes an example method, `CreateErrorBitmapSource`, that writes to a `WriteableBitmap` created with `PixelFormats.Bgr24`. Each pixel there is 3 bytes in blue, green, red order, located at `backBuffer + y * stride + x * 3`, where `backBuffer` comes from `BackBuffer` and `stride` from `BackBufferStride`:

```csharp
for (int y = 0; y < height; y++) {
    for (int x = 0; x < width; x++) {
        byte* pixel = backBuffer + y * stride + x * 3;
        pixel[0] = 0;    // Blue
        pixel[1] = 0;    // Green
        pixel[2] = 255;  // Red
    }
}
```

Writing 0, 0, 255 fills the image with red. This loop runs inside an `unsafe` block.